**Q: My CI script scans `/code-review` output for the word "Important" to decide whether to fail a build. It has stopped matching anything. Are there really no important findings?**

There may well be some, because the label was removed. Version 0.3.347 of the Claude Agent SDK for TypeScript changed the `/code-review` findings list so that it no longer says Important and no longer uses emoji.

Invert your script's logic. Treat a finding as important unless it carries one of three labels: Nit, Pre-existing or Ungraded. A finding with none of these labels is the kind your build check should count. Any matching on emoji markers needs to go as well.